Max output for Claude Sonnet 5.6 is 128K tokens, a figure that describes the synchronous Messages API. A higher ceiling of up to 300k output tokens exists in beta on the Message Batches API through the `output-300k-2026-03-24` header, but Claude Sonnet 5.6 is absent from the supported models. The models listed are Claude Opus 5.5, Opus 5, Opus 4.8, Opus 4.7, Opus 4.6, Claude Sonnet 5.5, Sonnet 5, Sonnet 4.6, and Claude Haiku 5.5.